A logistics company's route-notes app runs under an existing legacy zero data retention (Legacy ZDR) arrangement. A trial of another model on the Claude API returned a 400 error: "In order to access this model, your organization or workspace must have data retention enabled." The team would like to leave its current arrangement as it is.

The error appears because some models require 30-day data retention and Legacy ZDR doesn't cover the one called. Three options keep zero data retention:

- Use Enterprise Frontier Safeguards, provided the organization qualifies.
- When the model is Claude Opus 5.6, find out whether the organization can become eligible under Legacy ZDR.
- Choose a model that has no retention requirement. Claude Opus 5.5 is one.

The first two depend on the organization's qualification or eligibility, while the third is a change of model in the app.